A slash command such as `/data:write-query` or `/sales:call-prep` is available in a Claude session as soon as the plugin that provides it has been installed, and that plugin's skills fire whenever they are relevant. Installation is enough, since activation is automatic. This is how the plugins in Anthropic's GitHub repository anthropics/knowledge-work-plugins behave.